**I can't find any keep-alive guidance for Claude Haiku 5.5's prompt cache. Is refreshing it unsupported?**

It works: a `max_tokens: 0` request refreshed the Haiku 5.5 cache in a separate Anthropic test. Price is the issue. Claude Haiku 5.5 reads cached tokens at 0.1x the input price, while Claude Opus 5.5 and Claude Sonnet 5.5 read at 0.05x. At list prices, each keep-alive request on Haiku 5.5 therefore costs double, relative to input price.

Follow the any-model rules instead. Use the 5-minute default when turns are seconds apart or gaps over an hour are common. Use the 1-hour duration when about 1 gap in 20 or more falls between 5 minutes and an hour and few exceed an hour.